**Keeping a Claude API agent running when a tool fails**

Tools fail in ordinary use: a date arrives malformed, or a calendar service refuses an event because the guest list is too long. An application that runs tools for Claude should not let such an error crash its loop. The right response is to catch the error and report its message to Claude as the outcome of that call. The message travels in a `tool_result` block, the same kind of block that carries successful output, and the field that identifies it as a failure is `is_error: true` (written `"is_error": True` in a Python dictionary).